# Adding the `thinking` parameter just to send `"drop_block"`

The `thinking` parameter of a Claude API request holds the `"drop_block"` setting, which discards invalid thinking blocks and so stops the 400 "bound to a different conversation" error. It is sent with the beta header `thinking-binding-controls-2026-08-01`:

```json
{"thinking": {"type": "adaptive", "block_binding": {"prefix_mismatch_behavior": "drop_block"}}}
```

For requests that leave `thinking` unset today, adding this object alters nothing besides that setting. Models with preserved thinking, such as `claude-opus-5-5` and `claude-sonnet-5-5`, already think adaptively by default.